A systems administrator at a property management company already switched off skill creation for the whole staff in the Claude for Office add-in. Now the operations director wants a feature turned off only on some documents, and the admin's one-line setting cannot express that.

That setting is `disabled_features`, a single flat list in which a feature is on or off for everyone:

```
disabled_features='skills.authoring'
```

The `access_policies` key offers the same off switch and goes further. A statement with a `resource`, such as a Microsoft Purview sensitivity label, turns a feature off only on certain documents. A statement with `"effect": "allow"` keeps a feature off except for approved documents. Each statement can also carry its own `description` and source, so a block can be attributed in UI copy and telemetry, which `disabled_features` supports only in a limited way. The claude-for-msft-365-install plugin builds this value.